List Plugin Shares, one of the organization Plugins endpoints in the Claude API, returns the shares that the owner of a member-owned Plugin has given. Each share has one of three kinds of recipient: every member of the organization, an RBAC Group, or a single member. The endpoint is reached with this request:

```
GET /v1/organizations/plugins/{plugin_id}/shares
```